**I put `allowClaudeInChromeWithManagedMcp` in `~/.claude/settings.json` and Claude Code ignored it. Where does it actually belong?**

User settings are the wrong place for it. `allowClaudeInChromeWithManagedMcp` has Managed scope, meaning it belongs in the settings an organization deploys, and Claude Code takes it only from the device's own managed settings. Three locations count: a plist deployed through MDM, an HKLM registry key, or a system `managed-settings.json` file. Project and local settings files don't work either.

The key exists so that the built-in Claude in Chrome server can run while a `managed-mcp.json` file is deployed, which otherwise blocks it in terminal sessions. Ask whoever manages the machine to set it to `true` in one of those three places, and make sure you run Claude Code v2.1.282 or later.